**Is setting autoUpdaterEnforcementHours to 72 the same as leaving it blank?**

*The default is 72 hours, so I was going to write 72 explicitly in our Claude Desktop config for clarity. Harmless, right?*

It changes the behavior. `autoUpdaterEnforcementHours` ("Auto-update enforcement window", integer 1–72, since version 1.2581.0) sets the hours before a downloaded update force-installs, and it applies only when auto-updates are enabled.

Unset, Claude Desktop waits 72 hours and then restarts once the device has been idle for 10 minutes. On macOS it also waits up to 72 hours while the keychain is locked. With any number, 72 included, the app restarts when time runs out even if the user is active. Both modes still wait while Claude is mid-task on the device or the update server doesn't answer.